**I tarred up a session's `/workspace` on our self-hosted Claude Managed Agents server. The archive file exists, so am I done?**

Not yet, since a file on disk doesn't show that the copy is complete. Make two checks. First, confirm that the copy printed no error. Second, list the archive's contents with `tar -tf` and confirm that the files you expect are there. For an archive that you named `workspace.tar`:

```bash
tar -tf workspace.tar
```

When you want to look at the files, unpack the archive in an empty folder. Finish these checks before you archive the session, because archiving can't be undone and the session can lose `/workspace` at the stack's next check, which can come at once.